Searching an organization's own list of service accounts for an `svac_...` ID seen in a Claude usage report can turn up nothing. The ID may belong to an Anthropic-managed service account, which is kept out of the list of accounts that the organization creates. In the legacy Usage and Cost API for Claude Console organizations, such an account carries the usage of some Claude Managed Agents sessions.